**A few entries in my Claude batch came back as "expired". What do I do with those, and what other states should my Java handler cover?**

Resubmit the expired requests. In the Java SDK, each Message Batches API result is a `MessageBatchIndividualResponse` with a `customId()` (the ID that you assigned to the request) and a `result()`. That result has four possible outcomes, each checked with `ifPresent`: `succeeded()`, `errored()`, `canceled()` and `expired()`.

```java
String id = response.customId();
response.result().succeeded().ifPresent(ok -> System.out.println(id + ": ok"));
response.result().errored().ifPresent(failed ->
    System.out.println(id + ": " + failed.error().error()));
response.result().canceled().ifPresent(canceled -> System.out.println(id + ": canceled"));
response.result().expired().ifPresent(expired -> System.out.println(id + ": expired - resubmit"));
```

Collect the custom IDs from the `expired()` branch to find out which original requests need to be sent again.